**A new hire has the Workspace Limited Developer role. Is that enough to make their own Claude key for that workspace?**

Yes. A personal Developer API key scoped to one workspace can be created by a Workspace Developer, a Workspace Limited Developer, or a Workspace Admin in that workspace. Organization developers can create one too, provided they are members of that workspace.

Organization admins are covered everywhere, because they have the Workspace Admin role in every workspace. If your new hire has the right role and still can't create the key, an organization admin may have turned off key creation on the Security page of the Claude Console.